**Splitting a Client View meeting into rooms and changing the background**

Running breakout rooms in a meeting embedded through the Zoom Meeting SDK for Web's full-page Client View involves three calls: one defines the rooms from an array, one opens them and one closes them. Those calls are `ZoomMtg.createBreakoutRoom({ rooms: [...] })`, `ZoomMtg.openBreakoutRooms({})` and `ZoomMtg.closeBreakoutRooms({})`. To put an image behind the user's video as a virtual background, the app passes an `imageUrl` to `ZoomMtg.setVirtualBackground`.

```javascript
// Virtual background
ZoomMtg.setVirtualBackground({ imageUrl: '...' });
```